Ngozi leads customer experience at a subscription business and must tell her director where letting agents view a customer's browser would be useful. The co-browsing guide in the partner-built Zoom plugin (anthropics/knowledge-work-plugins) offers three illustrative scenarios for Zoom Cobrowse.

The first is complex form assistance, such as a multi-step insurance application, where the customer shares a PIN and the agent highlights the next field. The second is technical troubleshooting: a customer who cannot find account settings starts cobrowse from help chat, and the agent uses the pointer to show the navigation path, with no screen sharing software needed. The third is onboarding new users, where the order is reversed, because the onboarding specialist starts the cobrowse session and the customer joins via PIN. The specialist then guides the first-time user through features while annotations highlight key functions.